**Command channel in Zoom Video SDK Web: can I target one user, and does the receiver learn who sent it?**

Yes to both. The `CommandChannel` feature client in the Zoom Video SDK for Web has two sending methods: `send(text)` goes to all, and `sendToUser(userId, text)` goes to the one user you name. When a command is received, the `command-channel-message` event fires with the payload `{senderId, senderName, text, timestamp}`, so the sender's ID and name arrive alongside the text and a timestamp. A second event, `command-channel-status`, reports the status of the channel and carries a `ConnectionState`.